`TryPickText` is a method on response content blocks in the Anthropic C# SDK. Used as an `if` condition, it succeeds for text blocks and hands back the text block through an `out` variable, whose `Text` property holds Claude's words. A program applies it to each entry of `message.Content`, where `message` is the Claude API response from `client.Messages.Create`.

```csharp
foreach (var block in message.Content)
{
    if (block.TryPickText(out var textBlock))
    {
        Console.WriteLine(textBlock.Text);
    }
}
```